Pairing each API-issued channel ID with Slack's own channel ID across a whole workspace takes one loop in Python, with no cursor handling. The beta Claude Tag API, for Claude Enterprise organizations only, is queried by Slack's workspace ID, here `T01ABCD2EFG`, and extra pages load during iteration of `slack_channels.list`:

```python
import anthropic

client = anthropic.Anthropic()

channels = client.beta.organization.claude_tag.slack_channels.list(
    slack_workspace_id="T01ABCD2EFG"
)

# Automatically fetches more pages as needed.
for channel in channels:
    print(f"{channel.id}: {channel.slack.channel_id}")
```

If only one channel matters, add `slack_channel_id`. That lookup doesn't page, returns no cursor, and disregards a cursor or valid limit that you send.